An interior painter copied his Instagram caption, hashtags included, straight onto LinkedIn, and it looked out of place among the property managers he hoped to reach.

The social-content-engine skill in Anthropic's Small Business plugin separates what travels between channels from what does not. When a post is repurposed, the photo, the brand treatment and the core claim carry over. Caption length, hashtag count and register, meaning the tone of the writing, do not. The skill says LinkedIn copy that reads like an Instagram caption is the tell that a post was pasted across channels. For the painter, the picture and the main claim stay, while the skill's repurposing matrix calls for a LinkedIn caption reframed to the business outcome with no hashtags.